Recent conversations are the ones at risk when a personal Claude account is about to close. The safer course is to request a data export while the account is still open, because the export that Anthropic sends by email at closure may lack some newer chats or may contain those chats without their messages.